**Briefing: Payments, Workflows, Analytics and Compliance in the Deel Plugin for Claude**

**Intended users.** Deel's listing in the Claude marketplace says the plugin suits managers of small and large teams alike, citing teams of 5 and of 5,000. By the listing's account, Deel puts people data and workflows directly inside Claude, where users can pose questions, get instant answers and decide faster, securely.

**Payments and adjustments.** Four tools fall in this area. `add_off_cycle_payment_for_contract` is named for adding an off-cycle payment to a contract. Adjustments are covered by `create_invoice_adjustment` and `get_adjustments`. The fourth, `get_advance_eligibility_check`, is named for an eligibility check on an advance.

**Workflows.** The plugin has a tool for triggers, `add_workflow_trigger`, and a tool for actions, `add_workflow_actions`. Both carry the word "workflow", which matches the listing's statement that workflows come into Claude alongside people data.

**Analytics.** Another pair serves analytics. `create_analytics_tile` is named for creating a tile, and `get_analytics_metadata_by_entity_name` is named for retrieving analytics metadata by the name of an entity.

**Visas and compliance documents.** Visa requirements are the subject of `check_visa_requirement`. Compliance documents have two download tools, `download_employee_compliance_document_template` for a template and `download_submitted_compliance_document` for a document that was submitted.

**Reading note.** Speed, security and the range of team sizes are claims made in Deel's listing. The descriptions of individual tools above follow from the wording of the tool names.